Two Slack channels can give Claude different connectors, different models, and different instructions. Claude Tag allows this because a value set on a channel wins over the value set on its workspace. Where an admin leaves a setting unset for a channel or workspace, that level, known as a scope, inherits the setting from its parent scope.